**Choosing and writing a first skill**

A first Claude Code skill should cover one piece of knowledge that is enforced inconsistently today. Typical candidates are a security standard, an API design convention, or a brand rule. The skill is a folder with a `SKILL.md` file, and an engineer writes it, working from the policy owner's source of truth (the written, official version of the policy) and using Claude to help.